**Troubleshooting Claude on Amazon Bedrock with the Anthropic PHP SDK**

These entries cover `Anthropic\Bedrock\MantleClient`, the PHP client for the Messages-API Bedrock endpoint, created as `new MantleClient(awsRegion: 'us-east-1')`.

**AWS credentials are set in the environment but are not being used.** Reading them depends on a separate package. Check that the project has run:

```bash
composer require aws/aws-sdk-php
```

**A model ID copied from standard Claude API code does not work.** Bedrock IDs carry the prefix `anthropic.`. For Claude Opus 5.5, the argument is `model: 'anthropic.claude-opus-5-5'`.

**The prefix is present and the model is still unreachable.** Four models are absent from this client: Claude Opus 5.6, Claude Sonnet 5.6, Claude Fable 5.2 and Claude Mythos 5.2. For these, the spelling of the ID is not the cause, and a prefix does not make them available on `MantleClient`.

**Requests to a model older than Claude 4.7 are not accepted.** Look at the installed version of `anthropic-ai/sdk`. Starting with 1.0.0, the SDK sends API version `2026-10-21`, and Bedrock accepts that version only for Claude 4.7 and later models. Holding the SDK on the 0.x line resolves the mismatch:

```bash
composer require "anthropic-ai/sdk:^0.61"
```

**Code that uses `$client->beta` fails.** Through at least SDK version 1.22.0, `MantleClient` has no `->beta`, which puts the beta tool runner out of reach. Write the tool loop manually. In those versions the client also does not take `StructuredOutputModel` classes, so structured output needs a raw schema.